**Worked example: planning tests for a parser that reads Claude thinking responses**

Suppose a team maintains an internal wrapper around the Claude API, and several products want to turn on thinking through it. Before writing the parser, the team lists the cases that its tests must cover.

**Step 1: vary the request.** The wrapper passes along the `thinking` field. Because the effect of a value differs between models, the team treats each pairing of model and value as its own test case. Beside each pairing it records the display default and the limits that apply with thinking.

**Step 2: list the block types.** The first draft had one fixture, a response containing a thinking block. The team adds a second fixture for a redacted thinking block, which is the other thinking-related kind that a response can hold.

**Step 3: cover the life of a block.** Thinking blocks come with summaries and signatures, they can arrive in a stream, and they can go back to the API in a later request. That produces three groups of tests: reading a complete response, reading a streamed one, and building a follow-up request that obeys the rules for returning blocks.

**Step 4: add progress updates.** Whether these blocks appear depends on the model, so the parser cannot require them and cannot assume they are absent. The team adds the following cases.

| Case | What the test checks |
|---|---|
| Model that writes progress updates | The blocks are found where they sit in the response |
| Model that does not write them | Parsing succeeds without them |
| Streamed response | The updates are handled as they stream |
| Response that stops early | The wrapper applies the documented handling |